**Porting a download step from TypeScript to C# and Rust**

*Our TypeScript worker grabs the files that Claude's code execution tool produces with `client.files.download()`. Two new services will do the same. How is it spelled there?*

Each of those SDKs spells it differently. C# capitalizes both parts, `client.Files.Download()`, and Go uses that form too. Rust calls `files` as a method, `client.files().download()`, as Java does. The lowercase property form you already have, `client.files.download()`, is shared by TypeScript, Python and Ruby.

| Method | SDK languages |
| --- | --- |
| `client.Files.Download()` | C#, Go |
| `client.files().download()` | Java, Rust |
| `client.files.download()` | Python, TypeScript, Ruby |

All three correspond to the Files API endpoint `GET /v1/files/{file_id}/content`, and the files remain there until you delete them.